Consider an SMTP server at `smtp.example.com` that accepts mail without sign-in. A self-hosted Claude Managed Agents server then needs the hostname, a sender address and a recipient list, with no username and no password:

```yaml
mail:
  host: smtp.example.com
  from: cma-server@example.com
  recipients:
    - alerts@example.com
```

If sign-in is required, the credentials are split between two places. The name goes in the settings file as `username` inside this same `mail` block, while the password is set in the environment under `CMA_MAIL__PASSWORD`.